Tool-wrapping a reference document means removing it from the Claude API prompt and letting the model retrieve sections on demand through a tool. The prefix shrinks, but savings are not guaranteed, because the model may spend discovery turns fetching text it previously read inline. On the workload in Anthropic's cookbook, the tool-wrapped manual cost the same as the configuration with explicit cache breakpoints and gave back accuracy. Run the change against an eval before keeping it.